# Review: a plan to cut Claude Code sessions off from GitHub at the Agent Proxy

**Proposed change.** Block the GitHub hosts at the self-hosted Agent Proxy (public beta) with Claude Tag bundle rules. Leave runner group A on Anthropic-managed git. Keep starting group B like this:

```
SELF_HOSTED_RUNNER_NO_AGENT_PROXY_SESSION_TOKENS=1
```

**Comment 1: the block is partial.** Whether the hosts are blocked with bundle rules or with a request hook, sessions can retain some GitHub access by way of Anthropic.

**Comment 2: group A.** Anthropic-managed git is the git access that claude.ai sets up for a session. It works for github.com on runners that satisfy the Anthropic git proxy's requirements. On such a runner, though, more GitHub access can survive the block, for example calls to the built-in GitHub tools, whose names begin with `mcp__github__`.

**Comment 3: group B.** That variable makes a runner register directly with Anthropic, which can leave the same extra GitHub access open. It has a second cost. Direct registration needs the runner egress rule to allow the Anthropic API, and sessions can then reach that API without the proxy. During that time the proxy can't be relied on to restrict where sessions send data.

**Requested change.** Have every runner in the environment register through the proxy, with none on Anthropic-managed git. For group B, remove the variable and replace the runners, since each keeps its tokens that work without the proxy until it exits. On runners set up this way, Claude's calls to the built-in GitHub tools fail, with one exception: calls that start or stop watching a pull request.